# Glossary: reasoning terms for developers who store Claude Opus 5.6 conversations

**Thinking block.** A piece of conversation history that holds a model's reasoning.

**Dropped block.** A thinking block that the API removes because the target model can't read it. Dropped blocks aren't billed, so a conversation that changes models should still be sent with its full history.

**Carryover into Claude Opus 5.6.** Claude Opus 5.6 reads reasoning from Claude Opus 5.5, Claude Sonnet 5.6, Claude Haiku 5.5 and earlier models in those classes. From the Claude Fable and Claude Mythos families, only Claude Fable 5.2 and Claude Mythos 5.2 qualify.

**Carryover out of Claude Opus 5.6.** There is none. No other model receives its reasoning, and rollbacks and refusal fallbacks are no exception. A conversation that comes back to Claude Opus 5.6 regains the use of that model's own blocks.

**Account.** On the Claude API, an organization. Claude Opus 5.6 thinking blocks work only in the account that produced them or in a linked account, and the API drops them anywhere else. A company with several accounts replays each stored conversation through its original one.

**Linked organizations.** The arrangement to ask your account team about when conversations need to move between organizations you own.

**Thinking summary.** A summary of the reasoning. Claude Opus 5.6 delivers each one only after the reasoning ends, so an interface that streams summaries needs another way to show progress. LiteLLM users, and anyone whose client waits for text, should raise the timeout.

**Thinking titles (beta).** A possible replacement for summaries in such an interface.